**Q: What's the overall pattern for watching a whole Claude Managed Agents team (coordinator plus subagents) work live?**

Open one stream per thread. Read the session-level stream for the coordinator, and whenever a `session.thread_created` event announces a child, start a background watcher on that child thread's stream. The event carries `session_thread_id` and `agent_name`. In this Python example (`anthropic>=0.118.0`, beta), `watch_child` is your function that streams one child thread:

```python
import threading

BETAS = ["managed-agents-2026-04-01"]
with client.beta.sessions.events.stream(
    session.id, event_deltas=["agent.message"], betas=BETAS
) as stream:
    for ev in stream:
        if ev.type == "session.thread_created":
            threading.Thread(
                target=watch_child,
                args=(ev.session_thread_id, ev.agent_name),
                daemon=True,
            ).start()
        elif ev.type in ("session.status_idle", "session.status_terminated"):
            break
```